The customize skill provides guided customization of a user's profile in Legal Builder Hub, the Claude marketplace plugin that finds, evaluates and installs community legal skills. It lets the user change one thing without re-running the whole cold-start interview, which is the practice-profile interview that recommends and installs a starter pack of skills. Settings that customize can adjust include the practice profile, the installed starter pack and the watched registries.